**`BetaWebSearchToolResultErrorCode`**

`BetaWebSearchToolResultErrorCode` is the set of result error codes for the web search tool in the Claude API beta Messages reference. It has six string values: `invalid_tool_input`, `unavailable`, `max_uses_exceeded`, `too_many_requests`, `query_too_long` and `request_too_large`. These six make up the complete list for the type.

```
"invalid_tool_input"
"unavailable"
"max_uses_exceeded"
"too_many_requests"
"query_too_long"
"request_too_large"
```